A vice president running an acquisition review draws on expert calls, breaking headlines, a virtual data room and the deal team's shared messages. He wants to know which of these sources Claude can reach.

Anthropic's guide "Claude for the financial industry" lists MCP connectors relevant to financial services firms. These connectors use the Model Context Protocol (MCP), an open standard that lets Claude query a provider's system directly.

Four of the guide's categories apply to him. Industry research and expert networks are covered by GLG, Guidepoint, IBISWorld and Third Bridge. For news and real-time feeds, the list has Aiera and MT Newswires. Chronograph, Egnyte and SS&C Intralinks fall under diligence and data rooms. The productivity and collaboration group consists of Asana, Box, Google Workspace, Microsoft 365, SharePoint and Slack.